**Decision guide: `cli` or `code` in a Claude apps gateway policy**

Claude Code settings in a gateway managed policy sit under either `cli` or `code`. You write the same contents under both, so the choice is about where enforcement happens.

| Surface | `cli` (legacy) | `code` (recommended) |
| - | - | - |
| Terminal | Enforced | Enforced |
| VS Code and JetBrains extensions | Enforced | Enforced |
| Agent SDK | Enforced | Enforced |
| Claude Desktop's Code tab | Derived settings only | Can be covered |

**Choose `code` when developers work in the Code tab and your rules must follow them.** Under `cli`, a scoped rule such as `Read(./.env)` doesn't stop a user in that tab. Renaming the key isn't sufficient, though. The policy also needs a `desktop` key, users' machines need setup first, and web search turns off in Claude Desktop. The gateway server must run Claude Code v2.1.296 or later.

```yaml
managed:
  policies:
    - match: {}
      code:
        permissions: { deny: ["Read(./.env)"] }
      desktop: {}
```

**Stay on `cli` while machines aren't ready.** An existing `cli` file keeps working as it did. If a policy combines `cli` with a `desktop` key, the gateway logs a warning at boot and still starts.

**Let the boot warning prompt the decision.** While your policies use `cli`, a warning that names `serve_to_desktop` tells you the settings aren't reaching the Code tab. There are two responses:

* To cover the tab, move to `code` once users' machines meet the conditions for it.
* To remain on `cli`, add `serve_to_desktop: false` beside `cli` in a policy, which silences the warning.

Whichever key you pick, use it for every policy in `gateway.yaml`.